**Must I build a proxy to merge my MCP servers, or does the Messages API accept more than one?**

No proxy is needed. Claude's MCP connector (beta) connects to multiple remote servers in a single request. Add one definition per server to `mcp_servers`, each with its own `url`, `name` and `authorization_token`. Then give every server a corresponding MCPToolset, an entry of type `mcp_toolset` in `tools` that names the server:

```json
{
  "mcp_servers": [
    {"type": "url", "url": "https://mcp.example1.com/sse", "name": "mcp-server-1", "authorization_token": "TOKEN1"},
    {"type": "url", "url": "https://mcp.example2.com/sse", "name": "mcp-server-2", "authorization_token": "TOKEN2"}
  ],
  "tools": [
    {"type": "mcp_toolset", "mcp_server_name": "mcp-server-1"},
    {"type": "mcp_toolset", "mcp_server_name": "mcp-server-2"}
  ]
}
```

Merge those fields into a request that has `model`, `max_tokens` and `messages`, and send one MCP beta header that your platform accepts.